Lena's travel-booking bot uploads its chat logs to a bucket with a nightly script. The S3 reference `SessionStore` adapter of the Claude Agent SDK for Python can replace it, because messages get mirrored to S3 automatically during `query()`.

The adapter is unpackaged reference code, so she copies `s3_session_store.py` into her project. `boto3` is not a dependency of `claude-agent-sdk`, so she runs `pip install claude-agent-sdk boto3`. Then she passes the store through `session_store`:

```python
import anyio
import boto3

from claude_agent_sdk import ClaudeAgentOptions, ResultMessage, query
from my_project.stores import S3SessionStore  # her own copy

store = S3SessionStore(
    bucket="my-claude-sessions",
    prefix="transcripts",
    client=boto3.client("s3", region_name="us-east-1"),
)


async def main() -> None:
    async for message in query(
        prompt="Hello!",
        options=ClaudeAgentOptions(session_store=store),
    ):
        if isinstance(message, ResultMessage) and message.subtype == "success":
            print(message.result)


anyio.run(main)
```

A failed write doesn't block the chat; it is logged and emits a `MirrorErrorMessage`.